Docling MCP is a plugin that appears in the Claude marketplace. The Docling team made it, and its listing describes it as an MCP server for document processing and analysis. According to that listing, the server supports two ways of working: through a remote API, or through local conversion. The full description on the marketplace page reads "Docling MCP Server - Document processing and analysis with remote API and local conversion support".